A sheet-music transcription service has a capped agent run sitting paused, and every attempt to give it a higher limit is rejected, even with a figure far above what it has spent. The developer finds that the run's usage has come to include a model with no list price.

Claude Managed Agents cannot budget such models, because a session budget is measured at public list rates. Once a running budgeted session's usage includes an unpriced model, changing the budget is rejected. The way to resume is to remove the budget by sending `budget: null`, after which the paused work continues automatically.

That step carries a cost. Removal is one-way, so this session can never be given a budget again and the rest of the transcription runs without a cap. The developer should confirm that this is acceptable before removing it.